A genealogy-research site is about to connect Claude Managed Agents notifications to its Python backend. The developer plans to create the endpoint today, fetch the verification key from the Console next week, and then work out which constructor argument accepts it.

The first half of that plan fails. A Managed Agents webhook endpoint has a signing secret, prefixed `whsec_`, that is shown once, at creation in the Console under Manage -> Webhooks. It has to be saved at that moment.

The second half needs no work. The SDK looks for the secret in the `ANTHROPIC_WEBHOOK_SIGNING_KEY` environment variable, so the developer sets that variable on the server and builds the client with no extra arguments:

```python
import anthropic

client = anthropic.Anthropic()  # reads ANTHROPIC_WEBHOOK_SIGNING_KEY from env
```

From then on, `client.beta.webhooks.unwrap()` uses that secret to verify the HMAC signature on each delivery from Anthropic.